At a design consultancy, the finance manager keeps a spreadsheet in which staff guess how much of their Claude usage belongs to each client. The guesses are late and rarely add up.

The consultancy uses Claude Desktop on third-party (3P), which exports telemetry to the firm's own OpenTelemetry collector, and that export can carry extra attributes. There are two ways to add them. An administrator can set attributes in the `otlpResourceAttributes` key, with a value such as:

```json
{"cost.center": "4711"}
```

Alternatively, the administrator can define tags, which users fill in themselves. Tags are the way to see costs by a label that you define, such as a client, so they fit this case: the firm defines a client tag, staff fill it in, and the finance manager reads costs by client from the collected telemetry.